**"Claude isn't available for organizations with restricted compliance settings."**

This is Claude's reply to a mention in a Slack channel when restricted compliance settings, such as Zero Data Retention (ZDR), block Claude Tag for the Claude organization. The channel mention isn't the only place such wording occurs. Other Claude Tag actions in the same organization return similar messages, and those end with "not available for organizations with restricted compliance settings."